Trainual's plugin for Claude lets users pull four kinds of records: goals, scorecards, meetings, and team updates. It also lets them look up feedback, review cycles, and growth areas. All of this happens within the user's Trainual permissions, which determine what the plugin can access on that user's behalf. The plugin appears on the Claude marketplace under the name Trainual.